`DlpWebhookTimeoutError`, `DlpWebhookStatusError` and `DlpWebhookResponseError` are Claude Enterprise Inference hooks errors about your AI security server's reply. The first means no verdict came within the timeout you set. The second means the HTTP status was something other than 200, such as a redirect, and its entry can show the status and the size of the request body Anthropic sent, for example `HTTP 413` · `1.3 MB`. The third means a 200 arrived with a body that isn't a valid verdict or is larger than 64 KiB. Outside shadow mode, all three count toward the circuit breaker, which stops enforcement after sustained failures.